**Q: What's a "Not auto-joined" row in Claude Tag's auto-join table? Is it inactive?**

It's only partly inactive. In Claude Tag's **Auto-join channels** table, **Not auto-joined** marks a channel name pattern that the auto-join list no longer carries but that still has bundles attached to it.

Claude won't join any new Slack channels because of that pattern. The row's bundles, however, keep attaching in matching channels that Claude is already in. If you want that to stop, remove the bundles from the row. An Owner of your Claude organization has to make the change, since editing a row's patterns or bundles needs that role.